**I'm designing a tagging job for Claude Enterprise. Plan: fetch all projects from the project tags API, loop, set tags. Sound right?**

Step one won't work as drawn. The Admin API's project tag endpoints (in beta) read and set tags for a project ID that you supply, but they have no way to list projects. Your job needs another supply of IDs, and the right one depends on the kind of project. A project in the new projects experience has a `chan_` ID that appears in its claude.ai URL. A classic project has a `claude_proj_` ID, which comes from a CSV export in claude.ai, the Analytics API, or the Compliance API. If you choose the Analytics API, request the `read:analytics` scope when the Admin API key is created, because scopes can't be added afterward.